**Q: I heard about something called Efficient mode. We've got Chat and Cowork unified switched on for our Team plan, so shouldn't we have it? I can't find it anywhere.**

You haven't missed a setting. Efficient mode isn't available on Team plans, and having Chat and Cowork unified turned on doesn't change that. It is a current limitation of the new unified Claude experience, the version of Claude that combines chat and Cowork, for Team organizations. If cost is your concern and your organization has usage credits on, you can cap billing beyond members' seat allowances with an organization-wide spend limit in Organization settings > Usage. Per-member limits are also available for some organizations.